**I'm updating our on-call runbooks for self-hosted Claude Managed Agents 0.20.0. One page tells engineers to run `find-message` with the admin CLI from our old install. Does it need editing?**

Yes, edit it. The old admin CLI's `find-message` command started failing with version 0.20.0, so an engineer who follows that page after the upgrade gets an error. The replacement is `cma-server-admin`, which comes in the new release's archive, the `.tar.gz` file that you extract for the upgrade. Point the runbook at `cma-server-admin` from that archive, and search your scripts and scheduled jobs for other calls to the old CLI's `find-message` while you're there.